`POST /v1/organizations/invites` fails with a 400 error when a Claude Enterprise organization's plan draws on a finite pool of purchased seats and none is free. This Admin API endpoint does not purchase a seat to let the request through. A seat comes back to the pool when a pending invite is withdrawn or expires, or when a member is removed.